**Q: First time trying the Claude RAG cookbook. I created the summary database, searched right away, and got "No data loaded in the vector database." Calling `load_db()` failed too. What am I missing?**

You need `load_data`. In the Claude Cookbook retrieval augmented generation (RAG) guide, published July 2, 2024, the Python method `SummaryIndexedVectorDB.search` raises `ValueError("No data loaded in the vector database.")` when no embeddings are loaded. `load_db()` only reads an existing pickle file. When that file is missing, it raises a `ValueError` with the message "Vector database file not found. Use load_data to create a new database."

```python
level_two_db = SummaryIndexedVectorDB("anthropic_docs_v2")
level_two_db.load_data("data/anthropic_summary_indexed_docs.json")
```

`load_data` loads the pickle file if it exists, and otherwise embeds the chunks with Voyage AI and saves them.